A team with an application built for Claude Sonnet 5.5 can get a list of migration problems without having any of its files modified. Several changes in Claude Sonnet 5.6 can break existing Claude API code, and Claude can check for them on request. The instruction names the new model and rules out edits, and it is given through `/claude-api`:

```text
/claude-api list what breaks moving to claude-sonnet-5-6. Don’t edit code.
```